If the person who would normally triage a Code of Conduct report in the Model Context Protocol (MCP) community is personally involved in the incident, that person has to step aside, and the matter goes straight to the Core Maintainers. This is the recusal rule for MCP Community Moderators, and it covers any such incident. It appears in the MCP Contributor Ladder, SEP-2148 (2026-01-15), a Final proposal whose text does not reflect later changes.